**When I start a session for a blank agent on self-hosted Claude Managed Agents, the console asks for an environment. Any of them is fine, right?**

Not quite. A blank agent's built-in tools, such as `bash`, run on a worker, so pick an environment that a worker is polling. If no worker is polling the environment you chose, the agent's first tool call waits until a worker runs it.

Administrators are the ones who create environments, and they can see an environment's workers on its **Workers** tab in the console. If you aren't an administrator and don't know which environments have a worker, ask one to look at that tab before you start the session.